Arjun runs a bike shop and chatted with Claude for months under his Gmail address. He set up a Claude Team plan this morning, logged in, and found an empty chat list.

Nothing was lost. Claude keeps chats and projects under the email address used to log in, and creating a Team plan needs a work email address. Arjun's earlier chats, along with any subscription, remain unchanged in the personal account under Gmail.

To reach them, he clicks his initials or name in the lower left corner, where the menu shows the current email address. Since it isn't the one he used before, he clicks "Log out" and logs in with the Gmail address. Merging the two isn't possible: migration can't move chats from one email address to another, and the email address on an account can't be changed.